**A 20% share of US unicorn startups, supported with Claude**

A 20% market share of US unicorn startups is the client base that one insurance brokerage gives instant support to with Claude, according to a case study summary in Anthropic's guide to Claude for the financial industry. The same firm also relies on Claude to automate tedious insurance tasks. The brokerage is Newfront, which Anthropic describes as modern.